**Call history and call logs in the Zoom Phone API, compared**

Two parallel families of endpoints sit under the Call Logs tag of the Zoom Phone API, which counts 15 operations in the Zoom plugin's Phone reference (`skills/rest-api/references/phone.md` in Anthropic's knowledge-work-plugins repository). One family uses `call_history` in its paths and the other uses `call_logs`. The table pairs them, giving each endpoint's method, its path relative to `https://api.zoom.us/v2`, and its operation ID, the name that identifies the operation.

| Task | Call history | Call logs |
|---|---|---|
| Read for the account | GET `/phone/call_history` (`accountCallHistory`) | GET `/phone/call_logs` (`accountCallLogs`) |
| Read for a user | GET `/phone/users/{userId}/call_history` (`phoneUserCallHistory`) | GET `/phone/users/{userId}/call_logs` (`phoneUserCallLogs`) |
| Sync for a user | GET `/phone/users/{userId}/call_history/sync` (`syncUserCallHistory`) | GET `/phone/users/{userId}/call_logs/sync` (`syncUserCallLogs`) |
| Delete for a user | DELETE `/phone/users/{userId}/call_history/{callLogId}` (`deleteUserCallHistory`) | DELETE `/phone/users/{userId}/call_logs/{callLogId}` (`deleteCallLog`) |
| Add a client code | PATCH `/phone/call_history/{callLogId}/client_code` (`addClientCodeToCallHistory`) | PUT `/phone/call_logs/{callLogId}/client_code` (`addClientCodeToCallLog`) |

In four of the five rows, the two families share a method and differ only in one path segment. Syncing is a GET in both, on a path that ends in `/sync`.

The last row is where they part. A client code is added to a call history with PATCH, and to a call log with PUT, so code that moves from one family to the other has to change the method as well as the path.

Both families use the placeholder `{callLogId}` for deletion and for client codes, including on the `call_history` paths. The deletion operation IDs are also uneven: the history version contains "User" (`deleteUserCallHistory`), while the log version is simply `deleteCallLog`.